**Where MCP authorization extensions are submitted**

An author writing a specification that extends Model Context Protocol (MCP) authorization as an official extension submits it as a pull request on GitHub. The group that looks after the destination is the MCP Authorization Interest Group, which acts as its steward, though accepting extensions remains with Maintainers and Core Maintainers. The destination itself is the repository named `modelcontextprotocol/ext-auth`, often shortened to ext-auth.